**Q: A colleague told me MCP tool search is now on by default everywhere in Claude Desktop on 3P. Is that true?**

Not everywhere. MCP tool search, which loads MCP tool schemas on demand, is off by default on these third-party deployments of Claude Desktop:

* Microsoft Foundry
* A Claude apps gateway whose policy has `code` settings
* Any provider other than **Gateway** that is configured with a custom base URL, unless the URL is at Amazon's or Google's own host

On these, Claude Desktop also turns off Claude Code's other experimental beta features. The provider's Auto mode review is exempt, and so are the per-turn control and thinking header values, such as `per-turn-control-2026-07-01`, which sessions on newer models like Claude Sonnet 5.5 send.